Users of a Claude Code plugin can be kept on a single release until its author edits one string in `plugin.json`. That string need not follow semver, because no such check is made. The pin has no effect if the plugin uses a `command` source, comes from a claude.ai-hosted marketplace, or is loaded in place from a marketplace added from a local path. The manifest field that sets the pin is `version`.

```json
{ "name": "deploy-tools", "version": "1.2.0" }
```